`tid`, `oid` and `sub` are the Microsoft Entra claims whose values are the same in v1.0 and v2.0 tokens, so federation rule matches on them work with either version. In a Workload Identity Federation setup for the Claude API, v1.0 tokens change four things: the issuer URL (`https://sts.windows.net/<TENANT_ID>/`), the **Token issuer** selection in the Claude Console wizard (**v1 (sts.windows.net)**), the audience value (an identifier URI such as `api://<APP_ID>`) and the client ID claim name (`appid`).